Why would a JSON file read from disk arrive at the Claude API labeled `application/octet-stream`? A stream has no content type, and the Anthropic TypeScript SDK uses that label for any upload that lacks one. `File` and `Response` objects behave differently: when passed directly, their existing content type is what gets sent. Labeling the content yourself means setting the `type` option, either in `new File()` or in the SDK's `toFile()` helper.

```typescript
import fs from "node:fs";
import Anthropic, { toFile } from "@anthropic-ai/sdk";

const client = new Anthropic();

await client.files.upload({
  file: await toFile(fs.createReadStream("/path/to/data.json"), undefined, {
    type: "application/json"
  })
});
```